**`next.signal` in Claude Code mod hooks**

`next.signal` is an `AbortSignal` available on `next`, the third argument of a Claude Code mod hook written as `($, e, next)`. It aborts when the event that the hook is handling is abandoned, for example when the user interrupts. A mod should pass it to anything long-running inside the hook. In this JavaScript example, `longTask` is a function of the mod's own that accepts an `AbortSignal`:

```javascript
on('command.run', { command: 'standup' }, async ($, e, next) => {
  const text = await longTask(next.signal)
  return { text }
})
```